**Domain restricted sharing as an obstacle to Claude CMEK**

Domain restricted sharing (`constraints/iam.allowedPolicyMemberDomains`), where a Google Cloud organization enforces it, prevents Anthropic's service account from being granted access to a Google Cloud KMS key for Claude's customer-managed encryption keys (CMEK). Either of two changes lifts the block. One is a project-level exception. The other is allowing Anthropic's Cloud Identity customer ID, a value that Anthropic supplies when contacted.